Choosing `unrestricted` as the networking type for a Claude Managed Agents (beta) cloud environment is justified only when the agent has to reach sites that cannot be named ahead of time. Precautions come with that choice. Secrets and sensitive files stay out of the sandbox, and the agent gets no credentials beyond what the task requires. It is also worth considering a permission policy of `always_ask` or `auto` for the `bash` tool, and watching the session's events.